Checking whether the changes in a pull request follow the project's own guidelines is a task handled by a dedicated agent in the PR Review Toolkit, a Claude marketplace plugin with six review agents. Compliance validation of this kind belongs to the agent named Code Reviewer.